**Streaming a Claude response from the command line**

A developer working in a terminal can get a streamed Messages API response without writing SDK code. The command below uses the `ant` CLI to send "Hello" as a user message to `claude-opus-5-6` (Claude Opus 5.6) with a limit of 1024 tokens:

```bash
ant messages create --stream --model claude-opus-5-6 --max-tokens 1024 --message '{role: user, content: "Hello"}'
```

What turns this into a streaming request is the `--stream` flag on `ant messages create`.